A platform engineer is adding a page to an internal dashboard that lists local sessions and lets a colleague open one and read it. He wants to know how far the list reaches and whether the transcript starts at the beginning or the end.

Anthropic's Compliance API provides three local session endpoints:

```
GET /v1/compliance/apps/sessions/local
GET /v1/compliance/apps/sessions/local/{local_session_id}
GET /v1/compliance/apps/sessions/local/{local_session_id}/messages
```

The first lists local sessions across the organizations the key may read, so the reach of his list depends on the key he uses. The second retrieves one local session by its `local_session_id`. The third reads that session's transcript, and the order is oldest-first by default. With the default, his page can render messages in the order received and the reader starts at the earliest one.